**Porting commit rules to Python**

Rosa, a research software engineer, is translating a colleague's TypeScript commit agent into Python. She is unsure how to write the part that removes the credit line and the built-in commit directions.

In the Python Claude Agent SDK, she passes the settings to `ClaudeAgentOptions` as a JSON string, so the boolean is JSON's lowercase `false`. `includeGitInstructions` keeps out Claude Code's commit and pull request instructions, and the empty `attribution` values remove the `Co-Authored-By` trailer and pull request footer. Her own rule goes in `append` on the `claude_code` preset, Claude Code's system prompt.

```python
import asyncio
from claude_agent_sdk import query, ClaudeAgentOptions


async def main():
    async for message in query(
        prompt="Commit the staged changes for ticket PROJ-142",
        options=ClaudeAgentOptions(
            system_prompt={
                "type": "preset",
                "preset": "claude_code",
                "append": "Write commit messages as: <ticket id>: <summary>. Add no trailers.",
            },
            settings='{"includeGitInstructions": false, "attribution": {"commit": "", "pr": ""}}',
            allowed_tools=["Bash(git commit *)"],
        ),
    ):
        print(message)


asyncio.run(main())
```